`disableSideloadFlags` is the Claude Code managed setting that gates the `--plugin-dir` flag, which loads a session-only plugin. The marketplace allowlist, `strictKnownMarketplaces`, doesn't cover that flag, so an allowlist by itself leaves it usable.

```json
{
  "disableSideloadFlags": true
}
```

With this policy on a machine, `claude --plugin-dir ./x` exits with a message naming the setting.